**If the Claude advisor is shown my tool definitions, why doesn't it call them?**

*Seems odd to hand it the list and nothing else.*

Seeing and using are separate in the advisor tool (beta). The tool definitions reach the advisor model as part of a transcript that it reads as quoted context. That transcript includes:

* your system prompt
* the tool definitions
* earlier turns and tool results
* the text that the executor, the model doing the task, has written so far in this turn

The advisor itself runs without tools and without context management. It also operates under its own system prompt, supplied by Anthropic, so your system prompt is material that it reads rather than the prompt that it runs under. Its output is advice for the executor, which continues the task.